**Rejecting a weak cease-and-desist claim in writing**

A recipient facing a weak, overbroad or factually wrong claim may want to close it down without litigating, and a firm rejection letter serves that aim. The cost is commitment to a position: should the claim turn out to be colorable, the letter becomes an exhibit. One suggested way to draft it is `/ip-legal:cease-desist --send`, reframed as a response. Anthropic's claude-for-legal repository sets this out as option C, "Respond firmly (reject)," in the ip-legal plugin's cease-desist skill.